The `tool_choice` parameter of a Claude API request has no power over programmatic tool calling, the feature that lets Claude's code in a code execution container (`code_execution_20260120` or later) call your tools. It cannot compel a programmatic call to one particular tool. If it names a tool whose `allowed_callers` list has no `"direct"` entry, the request fails with HTTP 400 and `invalid_request_error`. One fix is to take the tool out of `tool_choice` so that Claude calls it from code. The other is to permit direct calls too:

```json
"allowed_callers": ["direct", "code_execution_20260120"]
```